Avoiding hallucinations and building complex prompts for industry use cases are the subjects that end the numbered chapters of Anthropic's course on prompt engineering for Claude. The first is treated in Chapter 8, Avoiding Hallucinations, and the second in Chapter 9, Building Complex Prompts (Industry Use Cases). In the table of contents of the Prompt Engineering Interactive Tutorial, kept in anthropics/courses on GitHub, both fall under the heading Advanced.